**Glossary: billing terms for tool use on the Claude API**

**Tool use request price.** The sum of up to three parts: every input token sent to the model, the output tokens that it generates, and any usage-based charge for a server-side tool.

**Client-side tool.** For billing purposes, a tool whose requests are priced the same as any other Claude API request.

**Server-side tool.** A tool that can incur charges beyond tokens, based on its specific usage. Web search, which charges per search performed, is an example.

**`tools` parameter.** The request field that carries tool names, descriptions and schemas. Its contents count among the input tokens.

**`tool_use` block.** A content block that appears in both requests and responses and adds tokens.

**`tool_result` block.** A content block that appears in requests and adds tokens.

**Tool use system prompt.** A special system prompt that enables tool use. The API includes it automatically when a request uses `tools`, and its size depends on the model.

**`tool_choice`.** The setting that selects which system prompt count applies. The values `auto` and `none` share one count, and `any` and `tool` share a second. On models with both counts published, the second is larger: Claude Opus 4.8 uses 290 tokens and 410 tokens. The counts assume one tool or more. A request with no `tools` and a tool choice of `none` gets 0 additional system prompt tokens.

**`server_tool_use`.** An object inside the response's `usage` object. Its `code_execution_requests` field tracks usage of the code execution tool, alongside the sibling fields `input_tokens` and `output_tokens`:

```json
{"usage": {"input_tokens": 105, "output_tokens": 239, "server_tool_use": {"code_execution_requests": 1}}}
```